In a board-game score tracker, each phone and tablet keeps its own tokens for the player's Claude account. When renewing them fails, the app opens the login screen automatically, and players report that logging in on the tablet soon kicks them off the phone.

The app uses Sign in with Claude (beta). When a token refresh returns `invalid_grant`, the app should treat the player as signed out and send them to sign in again with offline access, the approval that lets an app keep its access.

The automatic redirect is the part to change. A new sign-in with offline access ends the player's tokens on their other devices, so an app that keeps tokens on each device should let the user start it. The tracker can show a signed-out screen with a sign-in button and wait for the player to tap it.